**A colleague said my generated landing page looks like "AI slop." What does that mean in frontend terms?**

The term describes the generic look of AI-made interfaces. The frontend aesthetics prompt in the Claude Cookbook (October 2025, run in the guide with `claude-sonnet-5-5`) tells Claude that it tends to converge on generic, "on distribution" outputs, and that users call the result in frontend design the "AI slop" aesthetic. The prompt lists four signs for Claude to avoid:

- Overused font families: Inter, Roboto, Arial and system fonts
- Clichéd color schemes, particularly purple gradients on white backgrounds
- Predictable layouts and component patterns
- Cookie-cutter design that lacks context-specific character

Check your page against that list. Naming these defaults in your own prompt as things to avoid is one of the strategies the guide recommends.